# Support playbook: "a Cowork feature disappeared"

When a member says that part of Cowork is gone or behaves differently, an organization-level setting may have changed. The Claude Compliance API lists such changes at `GET /v1/compliance/activities`. Match the report to a candidate activity type.

| Member's report | Type to look for | What it records |
|---|---|---|
| "Cowork is unavailable." | `org_cowork_disabled` | Cowork was disabled for the organization |
| "The Cowork Agent is gone." | `org_cowork_agent_disabled` | The Cowork Agent was disabled |
| "Chat and Cowork are no longer unified." | `org_chat_cowork_unified_disabled` | The unified Chat and Cowork setting was turned off |
| "Claude stopped opening websites." | `org_cowork_browser_pane_disabled` | Claude can no longer open or use websites in a browser pane during sessions |
| "I can't run a cloud session." | `org_cowork_remote_disabled` | Members can no longer run sessions in Anthropic-hosted remote environments |
| "A connector tool asks me every time." | `org_cowork_mcp_always_allow_disabled` | Each use of a connector tool that can make changes requires approval |

Check for a later reversal as well: `org_cowork_enabled`, `org_cowork_agent_enabled`, `org_chat_cowork_unified_enabled`, `org_cowork_browser_pane_enabled`, `org_cowork_remote_enabled` or `org_cowork_mcp_always_allow_enabled`.

The last row has a limit. The "Always allow" option lets a member approve a change-making connector tool once and have later uses allowed automatically. It does not affect read-only connector tools, so it cannot explain a report about one.

`org_cowork_otlp_settings_updated` may appear nearby. It records an update to Cowork's OpenTelemetry monitoring export settings, which is a monitoring configuration change.